Complex, high-stakes customer support interactions in retail, travel, B2B SaaS, and marketplaces once had to be escalated to humans. An AI concierge whose primary model is Claude now resolves such interactions, according to an Anthropic case study on Claude Code. The concierge sits on Sendbird's infrastructure for messaging, voice, and video, which carries 7 billion conversations a month for enterprise companies. The company behind it is Delight.ai, a North American software startup, and the case study names AWS as its partner.